Before enabling streamed token estimates on the Claude API, check what a custom stream parser does when a `thinking_delta` event lands in a block that has no text field. That case is real under the `thinking-token-count-2026-05-13` beta header: estimate events, which report approximate reasoning tokens in `estimated_tokens`, may occur within an encrypted block of safety-redacted reasoning. The block type to allow for is `redacted_thinking`, and the concern applies to code that assembles blocks from events itself.